**Q: We already run Claude Security on every pull request. What would a scheduled scan add?**

The two modes look at different code. A Claude Security pull request review in GitHub Actions searches for flaws in the change that the pull request makes. A scheduled scan examines the whole repository. That wider scope lets it find two kinds of flaw as well: those in code that merged before you added the action, and those that a review missed. You can use either mode or both. The scheduled scan lives in a second workflow file, `.github/workflows/claude-security-scheduled.yml`, and writes its report to the job summary.